To get an Idira Secure Workload Access (SWA) JWT-SVID for the Claude API written to `/run/swa-agent/anthropic/token`, spiffe-helper needs the SWA Agent socket, an output directory, an audience and a file name. On a VM or bare-metal host the settings are:

```text
agent_address = "/run/swa-agent/api.sock"
cert_dir      = "/run/swa-agent/anthropic"
daemon_mode   = true

jwt_svids = [{
    jwt_audience       = "https://api.anthropic.com"
    jwt_svid_file_name = "token"
}]
```

Kubernetes differs only in the socket path, `/tmp/swa-agent/public/api.sock`. These settings go in `helper.conf`.